During a pilot of Claude Desktop at a publishing house, the sole IT generalist adjusts the managed settings several times a week. He would like a say in how often the app looks at its configuration again, rather than guessing when the next check happens.

The setting for this is `configRecheckIntervalMinutes`, the configuration re-check interval. It is an integer key, given in minutes, that Claude Desktop v1.46388.1 (2026-09-04) added to managed configuration. Under device management (MDM), it is deployed by that name through a plist or the registry.

If he uses JSON instead, in a local configuration file or bootstrap remote configuration, the key keeps its name and goes under `lifecycle`. He replaces the placeholder with his number of minutes:

```json
{
  "lifecycle": {
    "configRecheckIntervalMinutes": "<integer>"
  }
}
```